**Q: My worry is sensitive code paths an attacker can hit before authenticating. I believe one stage of the Claude Security plugin's attack surface analysis targets that. Correct?**

Correct. That is the early reachability audit, the second stage of the attack surface analysis in the Claude Security plugin for Claude Code. It looks for sensitive code that an attacker can reach before login, or without the victim doing anything. Its output is a ranked inventory that separates what must run early from what runs early by accident, so you can tell required pre-login code from code that is exposed unintentionally. If this is your only concern, you can request the early reachability audit on its own rather than all three stages.